# Streaming with the Claude SDK tool runner: one stream per API call

The tool runner is a beta helper in the Claude SDKs that drives the agentic loop: it sends a request, runs any tools Claude calls, returns the results, and repeats. Because one task can take several API calls, streaming from the runner does not produce a single flat feed of events. Every iteration of the runner hands back a stream object for one API call, and you iterate that object to receive the events of that turn as they arrive. Streaming code therefore has two levels: an outer loop that advances through turns and an inner loop that reads events.

The two-level shape is shared across languages, but the switch that turns streaming on is not. Three styles exist:

| Style | SDKs | What you write |
| --- | --- | --- |
| Request parameter | Python, TypeScript | `stream=True`, `stream: true` |
| Method on the runner | C#, Java, Ruby | `Streaming()`, `streaming()`, `each_streaming` |
| Dedicated constructor | Go | `NewToolRunnerStreaming`, then `AllStreaming(ctx)` |

Those six SDKs (Python, TypeScript, C#, Go, Java and Ruby) are the ones whose tool runner can stream. Two languages fall outside the table for different reasons. PHP has a tool runner, but streaming is not currently available with it, so a PHP runner yields whole messages. Rust has no tool runner of any kind, with or without streaming, and Rust developers write the manual tool-use loop, handling tool calls, tool results and conversation state in their own code.